**MCP App widgets from user-added local servers**

An MCP App is an interactive widget that Claude Desktop renders in place of a plain-text tool result. In Claude Desktop on 3P, a local MCP server that the user added can return such a widget, and the widget can call tools. Two ways of adding the server qualify: under **Settings > Developer**, or as an extension. The ability has a limit, because Claude Desktop refuses a widget's call to any tool that the organization's settings block.